When a population is small or highly varied, the primary way to sample it for SOX 404 control testing is to choose items by risk. The same approach can also supplement random selection in risk-based testing. Effort goes efficiently to the highest-risk items, with two drawbacks: the sample is not statistically representative, and some risks may be over-represented. The `audit-support` skill in Anthropic's finance plugin names this approach targeted (judgmental) selection.